**I've used Claude for a while and heard there are skills made for nonprofits. My understanding is that staff already have them and that they aren't limited to fundraising appeals. True?**

True, according to Anthropic's page for the webinar "Claude for Nonprofits: A Staff Guide to Making Claude Useful on Day One." It says the Claude for Nonprofits skills are "already in your account." Their job, as the page describes it, is to take the piece that's due from plan to a checked draft in your organization's voice. The session demonstrates this on a GivingTuesday appeal, and it presents the same pattern as applying to a grant report or a board update.